**Looking up one batch by its ID**

Priya runs the back end of a translation agency. Last night her script submitted a group of product descriptions to Claude as one batch job, and this morning she has only the job's ID in a log file. She wants to see what state that job is in.

The Claude API has an endpoint for this, called Retrieve a Message Batch, which belongs to the Message Batches API. She sends a GET request with the ID in the path:

```
GET /v1/messages/batches/{message_batch_id}
```

The response is a `MessageBatch` object describing that batch. Since it is a plain GET on the batch's own path, Priya needs only the ID from her log and her API credentials.